A new bucket is the route to Transcripts and Safety Cases in Enterprise Frontier Safeguards (beta) when your Amazon S3 bucket has fixed role names, such as `anthropic-efs-ingest`. Don't apply the setup file to the existing bucket to update its setup. Change to the new bucket, then select it under **Sealed Safety Data storage** and under **Safety Case and Transcript storage** before you save. On Claude Platform on AWS, ask your Anthropic account team before doing anything else. Should the **Connect storage** dialog hand you a file with fixed role names, leave it unrun and contact your account team.